Kenji builds operations reports for a freight broker. Whenever someone halts an agent job on the company's own machines, he wants to log which session it belonged to and when each stage happened.

The Claude API's beta Stop Work endpoint, `POST /v1/environments/{environment_id}/work/{work_id}/stop`, answers with a description of the work item, the unit of work in a self-hosted environment. The example 200 response, with placeholder values, looks like this:

```json
{
  "id": "id",
  "acknowledged_at": "acknowledged_at",
  "created_at": "created_at",
  "data": {
    "id": "id",
    "type": "session"
  },
  "environment_id": "environment_id",
  "latest_heartbeat_at": "latest_heartbeat_at",
  "metadata": {
    "foo": "string"
  },
  "secret": "secret",
  "started_at": "started_at",
  "state": "queued",
  "stop_requested_at": "stop_requested_at",
  "stopped_at": "stopped_at",
  "type": "work"
}
```

Kenji takes the session reference from `data`, the status from `state`, and his timeline from the six timestamp fields, `created_at` through `stopped_at`.